Zero data retention (ZDR) for Claude Code determines coverage in a Claude Enterprise organization that has enabled HIPAA but hasn't applied the separate HIPAA configuration. With ZDR for Claude Code, which is available for qualified accounts only, Anthropic's Business Associate Agreement (BAA) covers Claude Code in the terminal and in the Code tab of Claude Desktop. Without it, Claude Code is not covered, and Cowork is not covered there either way. Members can still use both products where an Owner has them turned on.